Blocking further interaction is one option when a Model Context Protocol (MCP) server fails to connect or authenticate in a Claude Managed Agents (beta) session. The developer can instead trigger a rotation of the credential, or leave the session running minus the tools of the affected server. Claude Managed Agents tries the connection again the next time the session moves from `session.status_idle` to `session.status_running`.